**Tagging a tool runner loop with a conversation ID**

A Messages tool runner loop has no conversation ID in its OpenTelemetry span unless the application supplies one through the Anthropic SDK. The option for this is `conversation_id`, written as `option.WithOpenTelemetryConversationID()` in Go, `ConversationId` in C#, and `conversationId` in Java, PHP, and TypeScript. Whatever ID is passed then appears as the `string` attribute `gen_ai.conversation.id` on the `anthropic.messages.tool_runner` span.